# Version note: how Claude Code checks and reports registered marketplaces

Being registered is not enough for a plugin marketplace to load in Claude Code. The checks repeat, and both their timing and their reporting have changed across versions.

**Current behavior.** Each marketplace has an entry in `~/.claude/plugins/known_marketplaces.json`, which Claude Code validates on every read. A failing entry is reported as `Marketplace "<name>" is added but ignored`, and the marketplace stops loading along with the plugins installed from it. The reason is visible directly: `claude plugin list` prints it with the fix for every affected plugin, and the `/plugin` **Errors** tab shows the reason and then the fix on the next line. For example, `Its git URL can't be used: <reason>` or `Its URL can't be read as an https:// or http:// address` tells you that the recorded source URL is one Claude Code will not clone or fetch from.

**In v2.1.286.** The reason and fix sentences were worded differently, for instance `Its recorded location is network-shaped or unclassifiable (never probed)`.

**Before v2.1.286.** Whatever the reason, it appeared only in the debug log. The shell command `claude plugin list` printed `Marketplace <name> not found`, and the **Errors** tab showed `Marketplace "<name>" is registered but was refused (see the debug log)`.

**Before v2.1.205.** Names reserved for official Anthropic marketplaces were checked only when a marketplace was added, so an entry whose name became reserved afterward kept loading. Since then, the reserved-name check has run whenever a marketplace loads or refreshes, and a reserved name from a source that isn't an `anthropics` GitHub repository stops the marketplace and its plugins.